At a company that routes API traffic through its own proxy, a DevOps engineer sets up an automated code reviewer. Commands get refused, and the review is reported as not finished.

The pull request review crew in anthropics/claude-quickstarts can behave this way behind a gateway or proxy. The crew runs in auto mode, which relies on a check of the agents' commands. If a gateway or proxy between the crew and the API drops that check, Claude Code can refuse the commands that need it, and the crew then reports the run as not finished.

He has two fixes. He can have the gateway or proxy pass the check through, or he can set `CREW_PERMISSION_MODE=dontAsk`:

```bash
CREW_PERMISSION_MODE=dontAsk python /path/to/pipeline.py --repo . --base origin/main --head HEAD
```

The authors' benchmark runs used dontAsk mode.